Members of a housing cooperative never read the forty-page minutes, so a volunteer is writing a Rust program that prints a short digest. He is unsure whether the PDF and the request for a digest go to Claude as separate calls.

The upload is one call, to the Files API; the question is another, to the Messages API, and it carries both parts. In the Anthropic Rust SDK, one user message holds a document block pointing at the uploaded file and a text block with the instruction:

```rust
let question = MessageParam::user([
    DocumentBlockParam::from_file_id(&file.id).into(),
    ContentBlockParam::text("Summarize these minutes."),
]);
let params = MessageCreateParams::new("claude-opus-5-6", [question], 16000);
println!("{}", client.messages().create(params).await?.text());
```

`file` is the value that `client.files().upload(...)` returned. `MessageCreateParams::new` gathers the model name `claude-opus-5-6`, the messages and the number `16000`; `client.messages().create(params)` sends the request, and `.text()` gives the reply as text for printing.